**Create the key at your provider first**

Using your own encryption key with Claude Platform begins outside Anthropic: you create the key in Azure Key Vault, Google Cloud KMS, or AWS KMS and keep the values that the setup steps tell you to copy. Only afterward do you register it with the Admin API as an external key for CMEK (customer-managed encryption key). The request identifies the provider as `"azure"`, `"gcp"`, or `"aws"` respectively, in the `type` field of `provider_config`, as in this Python value for Google Cloud:

```python
provider_config = {"type": "gcp", "key_name": "<full-key-resource-name>"}
```